**Reference Sheet: Tools in the PointOne Connector for Claude**

A tool is a named action that a connector makes available to Claude. The connector for PointOne, an AI-powered platform that law firms use for timekeeping and billing compliance, provides 16 of them. PointOne's entry in the Claude marketplace carries the tagline "Timekeeping and firm intelligence." The groupings below sort the tools by the subject in their names.

**Time entries (five tools)**
- `create_time_entries`
- `list_time_entries`
- `update_time_entry`
- `delete_time_entry`
- `release_time_entries`

**Timers (three tools)**
- `start_timer`
- `stop_timer`
- `get_active_timer`

**Compliance results (two tools)**
- `get_compliance_results`
- `list_compliance_results`

**Search (two tools)**
- `search_clients_matters`
- `search_rules`

**Remaining lookups (four tools)**
- `get_time_summary`
- `get_user_info`
- `list_codes`
- `list_timekeepers`

Half of the set, eight tools out of 16, deals with time entries or timers. Singular and plural forms differ within the time-entry group: `update_time_entry` and `delete_time_entry` end in the singular, while `create_time_entries`, `list_time_entries`, and `release_time_entries` end in the plural.

The tools act on the workspace of the signed-in PointOne user. Within that workspace, the marketplace listing says, Claude is able to find clients and matters, summarize time, view active timers, review billing guidelines along with classification codes, and check existing compliance findings.